**`running` and `idle` sessions that refuse archive or delete**

A `running` session in self-hosted Claude Managed Agents refuses both an archive and a delete. An `idle` session with a queued message can refuse the archive. In either case, which can come up while you repeat archives and deletes after a database restore, pause the session's agent and try again when the agent is `paused`. Interrupting the session is a poor substitute, because the agent can then answer a queued message again.